# Code review: a shell script that runs Claude Code non-interactively

The script under review runs Claude Code with the `-p` flag (non-interactive mode) against the Anthropic API:

```bash
claude -p "Run the linter" --model sonet --output-format json 2> warnings.log
claude --continue -p "Summarize the results"
```

**Comment 1: `sonet` is a typo.** Claude Code doesn't reject a mistyped `--model` value up front; the failure arrives with the first request. A near miss like this can produce `Claude Code doesn't recognize the model "<model>". Did you mean "<suggestion>"?`, meaning the ID is unknown but close to a recognized name or alias. Change it to `sonnet` here, where it is set. Had the ID been deliberate, leaving it would be right, because the session sends it as written; you would only correct the context window if Claude Code assumed the wrong one.

**Comment 2: `warnings.log` is the wrong place to learn the model.** Claude Code warns when the installed version lists a retirement date for the requested ID on your provider, or remaps it to a newer model. Interactive sessions display that as a startup notice. From v2.1.182, non-interactive mode sends it to stderr in the default text output format. This script uses `--output-format json`, so it should read the actual model from the `modelUsage` field of the result message. The same applies to `stream-json`.

**Comment 3: state the model on the second call.** A session reopened with `--continue` or `--resume` normally keeps its saved model, but exceptions send it through the model priority order. Passing `--model` or setting `ANTHROPIC_MODEL` makes the choice explicit.

```bash
claude -p "Run the linter" --model sonnet --output-format json
claude --continue -p "Summarize the results" --model sonnet
```